**What ngrok is**

ngrok, as its Claude marketplace listing describes it, is "developer infrastructure that routes and secures traffic to your apps, APIs, and AI models." The listing adds that ngrok manages connectivity between all of the tools and platforms a developer uses to put services online. By that account, neither the place where those services are deployed nor the network they sit on matters.